You may keep serving an end customer whose Claude Platform user profile has `enforcement_status` set to `restricted`, provided the restriction Anthropic opened has an end date. Such a limit might apply to only some models. To tell whether this case applies, read the profile's `enforcement_actions` list and look for an entry whose `type` is `restriction` and whose `expires_at` holds a time instead of `null`.